The developer of an inventory-forecasting app wants one agent's model calls to run in a chosen part of the world. She added a location field to the agent, and her server, which uses `vertex`, refused the request.

In self-hosted Claude Managed Agents, an agent pins the region where inference runs by setting `inference_geo`. The spelling differs by SDK language: it is `inferenceGeo` in Java and PHP, and `InferenceGeo` in C# and Go.

The field works only when the server's inference provider, set in `inference.provider`, is `anthropic` (the Claude API). With any other provider, meaning `bedrock`, `vertex`, `foundry` or `gateway`, the server refuses requests that set it. She has two options: use `anthropic` and set `inference_geo` on the agent, or stay on `vertex` and leave the field out of her requests.